**The 0.50 threshold in month-end payroll checks**

A difference above 0.50 triggers a flag when Anthropic's small-business plugin compares payroll connector totals with the books. To reach that number, the month's payroll expense lines in the ledger are first matched by date. The sum of net pay and employer taxes is then subtracted from the ledger figure. The result appears in the Delta column of the Payroll sheet, which the month-end-prep skill adds to its close packet workbook only if a payroll connector is connected.